**Q: One of our Claude Managed Agents custom tools sends an invoice email. I've been assuming the TypeScript reference loop guarantees each tool call executes exactly once. True?**

It doesn't guarantee that. The reference custom tool loop, Anthropic's restartable TypeScript client pattern for Managed Agents, reruns any tool that was still executing when your client process died. If the process goes down after the email leaves but before your tool finishes, the restarted loop invokes that tool again, and a naive implementation mails the invoice twice.

Write every custom tool so that a second run does no harm. For the invoice case, that could mean having your `callTool` function check whether this invoice was already sent before it sends anything.